An office manager at a landscaping firm is writing a handover note and needs to explain, in order, what happens when someone asks the assistant to file a customer email on a sale in HubSpot.

The log-email example in the crm-autopilot skill, part of Anthropic's small-business plugin, gives her six steps, shown with sample data:

1. **Identify intent.** The words "this thread" select the email path.
2. **Gather context.** The skill reads the thread.
3. **Resolve contact and deal.** It looks up the contact and her open deals in HubSpot.
4. **Execute.** It writes an email activity on the deal.
5. **Approval gate.** In this example there is no separate gate, because the user explicitly asked for the write.
6. **Report.** It tells the user what was logged and where.

The example covers the case with an existing contact and exactly one open deal.